The WebSockets troubleshooting guide of the partner-built Zoom plugin for Claude names two common causes for a Zoom WebSocket connection that receives no events. The first is a mismatch between the event topics that were subscribed to and what the developer is testing. The second is an app or subscription that is not enabled, or not deployed, as the account settings require. The plugin and its guide are in Anthropic's knowledge-work-plugins repository on GitHub.